**Raw `\e]8;;` characters in my status line**

*I always figured `echo -e` handles escapes. But my Claude Code status line prints `\e]8;;` as plain text where a link should be. What am I doing wrong?*

The problem is how the script prints the sequence. Text like `\e]8;;` is the start of an OSC 8 hyperlink escape sequence, and seeing it literally means the escape wasn't interpreted. Replace `echo -e` with `printf '%b'`, which handles escapes more reliably. If your shell script keeps the link text and its escapes in a variable named `LINK`, the change looks like this:

```bash
# Instead of: echo -e "$LINK"
printf '%b' "$LINK"
```

Once the sequence prints correctly, the link is clickable only in a terminal with OSC 8 support, such as iTerm2, Kitty or WezTerm.